`@anthropic-ai/vertex-sdk`, Anthropic's TypeScript/JavaScript library for the Claude API on Google Vertex AI, supports three authentication methods. The first is the default Google Cloud authentication flow, which the `AnthropicVertex` client uses automatically. The second is a custom `GoogleAuth` configuration, handed over through the `googleAuth` option. The third is a pre-configured `AuthClient`, supplied through the `authClient` option.